A tutoring platform runs one worker per school district. The developer can't rule out `ANTHROPIC_API_KEY` being set on those hosts and wants a safety net in case it goes out instead of the district's credential.

Linked billing, in the Claude Platform OAuth beta, gives each linked customer an OAuth access token and ties the customer's Claude organization to one of your user profiles. For a process where an API key might sit beside that token, add three things to every request:

- the `anthropic-user-profile-id` header, which names the customer
- `billing_policy` with `bill_to: "user_profile"`
- the `user-profiles-billing-2026-10-01` beta header

With these in place, a request that the Claude API authenticates with the key either fails or bills the customer that the header names. Without `bill_to: "user_profile"`, Anthropic would bill that request to the tutoring platform.